The team behind a recipe-planning app keeps a checklist of Console clicks for forwarding Claude traces to its monitoring gateway. A developer wants to turn that checklist into a Python script.

The Admin API's telemetry destinations API does this. A destination tells the Claude API which OTLP endpoint receives OpenTelemetry spans and how to authenticate with it. Using admin credentials, the Anthropic Python SDK creates one like this:

```python
import anthropic

client = anthropic.Anthropic()

destination = client.organization.telemetry_destinations.create(
    endpoint_url="https://gateway.example.com/otlp",
    headers={"authorization": "Bearer YOUR_OBSERVABILITY_API_KEY"},
    traces={"content_mode": "metadata_only"},
    workspaces={"type": "all"},
)

print(destination.id)
```

The developer substitutes the gateway's own URL and headers. Here `traces` selects metadata-only spans, `workspaces` covers all workspaces, and the returned `id` identifies the new destination. Later chores can be scripted too, since other methods of the same API list, test, change, or delete destinations, or add or remove one workspace.